The Claude Code terminal CLI is installed and started with three commands:

```
curl -fsSL https://claude.ai/install.sh | bash
cd <your-repo>
claude
```

The first line fetches the install script from `https://claude.ai/install.sh` and runs it with `bash`. The second moves into the repository to work on, with `<your-repo>` replaced by its path. The third, `claude`, launches Claude Code there. This route is the alternative to opening the Code tab in Claude Desktop.